Monday morning at a public library system begins with a question: which of the weekend's book-list jobs ran, and in what state did they end up? The developer wants a compact inventory, not pages of full records.

Those jobs are sessions on Claude Managed Agents, each a running instance of an agent, and the `ant` CLI lists them from a shell:

```sh
ant beta:sessions list --transform '{id,title,status,created_at}' --format jsonl
```

The `--transform` expression selects four fields from each session: its unique `id`, its human-readable `title`, its `status` and its `created_at` timestamp in ISO 8601. `--format jsonl` produces the output as JSONL. The status will be `idle`, `running`, `rescheduling` or `terminated`, and `terminated` covers both completion and unrecoverable error, so it doesn't by itself mean failure.

The session list operation is paginated, which the developer should keep in mind once the library has accumulated many sessions.